**`/v1/sessions/{session_id}/threads/{thread_id}/stream` (Claude Managed Agents)**

`/v1/sessions/{session_id}/threads/{thread_id}/stream` is the event stream of a single session thread in Claude Managed Agents (beta), and every thread in a multiagent session has one. It serves for investigating a specific agent's reasoning and tool calls. Critical events are already proxied to the primary thread, the session-level stream, but that view is condensed. For an agent's detailed activity, stream its thread at this path or list the thread's events.